Whether spans are reaching an Anthropic OpenTelemetry destination can be read from three values. The latest successful delivery has its time in `last_success_at`, which stays `null` while no delivery has succeeded. The latest failed delivery is described in `last_error` and timed in `last_error_at`, both `null` while nothing has failed. The Anthropic Terraform provider groups these read-only strings under `delivery_health.traces` of the `anthropic_beta_telemetry_destination` resource.